`/employment-legal:expansion-kickoff` is the command that runs the `expansion-kickoff` skill in the employment-legal plugin of Anthropic's claude-for-legal repository. The skill starts international expansion planning, and its argument is a country name (the argument hint reads `[country name]`). For example:

```
/employment-legal:expansion-kickoff Germany
```

The argument can be left off. Run with no country, the skill asks which country the expansion concerns.